**Three customers' untrusted jobs, one Google Cloud account: where do I draw the lines?**

*We host our own sandboxes for Claude Managed Agents through Claude Models on Google Cloud (Anthropic managed). Three customers submit code we don't trust. What unit should each one get?*

Give each one its own Google Cloud project. On Claude Models on Google Cloud (Anthropic managed), where Managed Agents is in beta, the project is the boundary that separates untrusted self-hosted workloads, and the workspace is not. The worker, meaning the process you run to claim work items and execute tool calls, authenticates through an IAM role that applies to every workspace in its project. Three untrusted workloads therefore call for three projects. In each of them, also run tool calls where they can't reach the worker's cloud credentials or the cloud metadata server.